"What does the automatic check actually look for?" asks a developer at a commercial print shop, who maintains the prepress instruction folders that staff upload to Claude Cowork. The folders are custom Agent Skills, and the check is Skill content scanning in Claude Enterprise, controlled by the **Plugin security scanning** setting.

Each scan looks for signs of malicious behavior. These include code that executes in a hidden way, your data being transferred to an outside service, and instructions that tamper with Claude's safeguards. An organization that has scanning available should switch it on.

The developer's manual review stays on the calendar, because scanning is a complement to the review checklist, not a substitute. A person still reads every file, runs scripts in a sandbox to compare outputs with the Skill's description, checks for hardcoded credentials, and confirms where external URLs lead.